An investment committee member looks at a bullish draft on a small equipment maker and asks two blunt questions. What are today's buyers already assuming about growth? And would this company really be worth that much in total, given its industry?

Both questions appear among the sanity checks in Task 3 (Valuation Analysis) of the initiating-coverage skill, in Anthropic's anthropics/financial-services repository. The implied growth check asks what growth the market is pricing in at the current price, then whether that figure is reasonable given the company's trajectory. The market cap reasonableness check asks whether total market capitalization, the value of all the company's shares, makes sense given company size and peers. It also asks whether the company would be too large or too small relative to its industry. Task 3 says these checks are always performed.